**How can I tell who made a given Managed Agents agent on Amazon Bedrock?**

Read the `created_by` field of the agent object in the beta Claude Managed Agents API. It identifies the caller that created the agent and keeps the same value on every version. It is null when no creator was recorded, so handle that case. Otherwise its `type` tells you what kind of caller it was:

- `person_actor`: a person who signed in through an identity provider, with `issuer` (the provider) and `subject` (the person's subject there).
- `role_actor`: an IAM role, with `arn` and `role_id`.
- `iam_user_actor`: an IAM user, with `arn` and `iam_user_id`.
- `root_user_actor`: the root user of an AWS account, with `arn`.